One control on Claude Platform covers both thinking and non-thinking requests. With thinking off, it still governs the text and tool calls in the response, and with thinking on, it governs the thinking tokens too, because its scope is all output tokens. The same control is the recommended choice for setting thinking depth wherever adaptive thinking is available. Its name is effort.